**How Claude learns what a newly written tool function expects**

A developer who has just finished a tool function for Claude on Amazon Bedrock still has to tell Claude which arguments the function takes and how it should be used. A tool function is the developer's own code that Claude can decide to use. The next piece to write, directly after that function, is the one that carries this information to Claude, and it is called the tool's JSON schema.